Download artifact content and Get artifact metadata are Compliance API endpoints for Claude Enterprise that take a `version_id` from a chat message's `artifacts` array. The first returns that version's text, and the second returns only its metadata. Get project document content and Get project document metadata take the ID of a `project_doc` attachment, returning the document's plain-text content or its metadata, respectively.